**Query parameters of List Vaults**

List Vaults (`GET /v1/vaults`), a beta endpoint of the Claude API, takes three query parameters, and all of them are optional:

- `include_archived` is a boolean that controls whether archived vaults appear in the results.
- `limit` is a number that caps how many vaults come back per page.
- `page` is a string that holds the `next_page` value of an earlier response and selects the following page.

A request that sets none of the three is valid.

```
GET /v1/vaults?include_archived=true&limit=50
```